# Checklist before planning an Inference hooks rollout

Inference hooks route governed prompts to an AI security server, an HTTPS service run by your organization or its security vendor, for a verdict before inference. Work through these items before committing to a build.

**Organization type**
- [ ] You are a Claude Enterprise organization. Claude Platform organizations, meaning API access through the Platform, are out of scope.
- [ ] The traffic you want to govern isn't on Amazon Bedrock or Google Cloud, where Inference hooks are not available.

**Permission**
- [ ] The person doing the setup holds `organization:manage`. Only the Owner and Primary owner roles have it.

**Reach of the hook**
- [ ] The plan calls for a single hook. It governs conversations in all Claude products in the organization, including but not limited to claude.ai, Cowork, Claude Code, Claude for Microsoft 365, Claude Tag and Claude in Chrome.
- [ ] The server expects requests that originate on the web, in desktop and mobile apps, in the CLI and in Slack.

**Files**
- [ ] You treat file checks (beta) as narrower than the conversation hook. They miss some uploads and some routes by which content reaches Claude.
- [ ] If decisions will rest on Microsoft Purview sensitivity labels (MIP labels), you know that a covered file can be allowed or denied by label with **Send file content** off.

**Content of requests**
- [ ] No rule depends on system prompts or tool definitions, which are never included.
- [ ] No rule assumes inspection of saved preferences, project instructions, project documents or selected code. Content a user provides outside a message might not be inspected.